**Q: When something is blocked on the Readiness page in Claude for Government, how do I know whether it's my job to fix it or somebody else's?**

Look at the first unfinished required step on your organization's Readiness page (**Settings > Readiness** in the organization admin portal). That step explains why it is blocked and then does one of two things.

It may offer a button that takes you to the page where the fix is made. Otherwise it names the party it is waiting on, with a label such as **Waiting on Anthropic** or **Waiting on your tenant admin**. Credits are an example of something an organization owner cannot supply, since only Anthropic can add them. Spend caps are another, because only a tenant administrator can change them.